**If I stop a cost-cutting hillclimb and resume it in a new session tomorrow, how does it know I wanted lower cost and not a higher score?**

It knows because the goal is written into `_state.json`, the state file for the loop that edits your Claude-powered app and re-runs a fixed eval. Recording it there keeps a resumed session from silently reverting to climbing the score. A cost goal looks like this:

```json
"goal": {"target": "cost_usd", "direction": "lower", "hold": ["accuracy"]}
```

Here `target` names the metric to move, `direction` says that lower is better, and `hold` lists accuracy as the metric to keep within noise of baseline. Write the entry as soon as the goal is agreed.